# Design Note: Fitting Two Older MCP Deprecations into the Lifecycle Policy

When SEP-2596 (created 2026-04-17) introduced a formal lifecycle for Model Context Protocol (MCP) features, the specification already described two features as deprecated. The policy as accepted recorded them this way:

| Feature | Migration target | Earliest removal |
| - | - | - |
| HTTP+SSE transport | Streamable HTTP | Three months after SEP-2596 is Final |
| `includeContext: "thisServer"` / `"allServers"` | Omit the field or use `"none"` | Follows Sampling (SEP-2577) |

**The clock.** A new deprecation waits at least twelve months, counted from the release of the revision that marks it Deprecated. Applying that to these two would have restarted a wait already served, since each had been publicly deprecated for well over twelve months. They received a three-month grace period instead, counted from the date the SEP reached Final. The length mirrors the shortest window allowed under expedited removal, the route reserved for active security risks.

**The decision.** For HTTP+SSE, the close of the three months opens the possibility of removal. The Core Maintainers still have to choose to remove it while preparing a release.

**The dependency.** `includeContext` is a parameter of `sampling/createMessage`, and SEP-2577 deprecates Sampling entirely. The two values therefore track Sampling's schedule rather than a removal clock of their own, and they go no later than Sampling does.

**The markings.** Neither feature fits the usual `@deprecated` tag neatly. A string-literal union cannot hold per-value tags, so the annotation covers the whole `includeContext` property although the values named for deprecation are just `"thisServer"` and `"allServers"`. HTTP+SSE defines no types in `schema.ts`, which leaves the transport prose as the only place for its notice.